**Q: One of our internal services has only an `http://` endpoint. Will the self-hosted Agent Proxy attach a saved credential to it? Also, does a nonstandard port matter?**

It won't. The proxy sends saved credentials over TLS only. A request that would carry a saved credential over plain HTTP is refused with HTTP 403, and nothing is sent to the host. The service needs a TLS endpoint before it can receive the credential.

As for ports, `allowed_hosts`, the list in each secrets file entry that decides where a secret may go, doesn't limit them. Listing a host there doesn't restrict the secret to one port on that host.